"Data Gaps & Recommendations" is a checklist in the guideline template of Brand Voice, Tribe AI's plugin for Claude Cowork. The template describes its content as "What's missing and specific actions to fill gaps". Each checkbox item names one gap in the material behind the generated brand guidelines and pairs it with a recommendation for filling that gap:

```
- [ ] [Gap 1]: [recommendation to fill it]
- [ ] [Gap 2]: [recommendation to fill it]
```